**Q: What request sets a cost code on a Claude project? I planned to use the ID from my browser's address bar.**

That's the wrong ID. The Admin API identifies a project by its `claude_proj_` ID, not the ID in the project's URL. For project tags, in beta on Claude Enterprise plans, send:

```
POST /v1/organizations/apps/projects/claude_proj_.../tags
Header: anthropic-beta: ce-project-tags-2026-10-09
Body: {"tags": {"cost_code": "CC-1042"}}
```

Here `cost_code` is a tag an Owner already created and `CC-1042` is the value. Use a key with the `read:project_tags` and `write:project_tags` scopes. Paths and names may change during the beta, and the Admin API can't yet tag projects on the new version of projects.